Before his investment banking group installs a plugin from Anthropic's anthropics/financial-services repository, Devraj, who looks after the group's tooling, wants to know what happens when an analyst asks it for a buyout model. He is curious where the modeling instructions actually come from.

The `/lbo` command in the financial-analysis plugin answers this in one line of its definition file, `commands/lbo.md`:

```
Load the `lbo-model` skill and build a leveraged buyout model for the specified company or deal.
```

So the command gives Claude two steps. First it loads a skill named `lbo-model`; skills are one of the parts, alongside slash commands and data connectors, that the repository's vertical plugins bundle. Then it builds the leveraged buyout (LBO) model for whichever company or deal the analyst specified. Per the repository's README, the resulting model is a draft staged for human sign-off, and users are responsible for verifying outputs.